Floor-sensor logs for an escape-room operator are large, so the developer fetches them in a background process and lets the agent begin right away. The logs also go to a scratch folder that he picked himself. The agent's report sometimes says it found no data.

Two details matter when staging files for Claude Managed Agents (beta) in a self-hosted sandbox: the place and the time. The place is the working directory, which an SDK worker sets as in `EnvironmentWorker(client, workdir="/workspace")` in Python. The time is before any tool runs, so staging should be finished by then.

Anthropic doesn't mount files into self-hosted sandboxes, so the developer's launch code does this work. His spawn script should retrieve the session with `GET /v1/sessions/{session_id}`, read the log location from `metadata`, and complete the copy into the working directory ahead of the first tool call.